**Q: I thought Claude Code hooks were just shell scripts. A coworker says one can have a model decide whether to block something. Is that real?**

It is. Claude Code supports five hook types: `command`, `http`, `mcp_tool`, `prompt` and `agent`. A prompt-based hook (`type: "prompt"`) uses an LLM to evaluate whether to allow or block an action. An agent hook (`type: "agent"`) spawns an agentic verifier with tool access. This prompt hook on the `Stop` event asks whether all tasks are complete:

```json
{
  "hooks": {
    "Stop": [
      {
        "hooks": [
          {
            "type": "prompt",
            "prompt": "Evaluate if Claude should stop: $ARGUMENTS. Check if all tasks are complete."
          }
        ]
      }
    ]
  }
}
```

Not every event supports every type. `Setup`, for example, accepts only `command` hooks.